**Why a request pends after a bad code**

When a diagnosis or procedure code fails validation, the request needs either clarification or a corrected submission, so it is automatically set to PENDING. This applies to ICD-10 and CPT/HCPCS codes alike. The user can fix the code and rerun validation, carry on knowing the recommendation will be PENDING, or abort the review altogether. The rule comes from rubric.md, the file holding the decision rules of the Prior Authorization Review skill in the anthropics/healthcare repository.